For a SigV4 principal that should call Claude in real time but never use batches on Claude Platform on AWS, deny three actions:

```json
{
  "Effect": "Deny",
  "Action": [
    "aws-external-anthropic:CreateBatchInference",
    "aws-external-anthropic:GetBatchInference",
    "aws-external-anthropic:ListBatchInferences"
  ],
  "Resource": "*"
}
```

The rest of the IAM policy consists of allows. On `arn:aws:aws-external-anthropic:*:*:workspace/*`, allow the `aws-external-anthropic:` actions `CreateInference`, `CountTokens`, `GetModel`, `ListModels`, and `GetWorkspace`. On `"*"`, allow `aws-external-anthropic:ListWorkspaces` and `sts:TagGetWebIdentityToken`. Also on `"*"`, allow `sts:GetWebIdentityToken` on the condition that `aws:CalledViaLast` equals `aws-external-anthropic.amazonaws.com` and `sts:IdentityTokenAudience` names `https://api.anthropic.com` or `https://platform.claude.com`. Together these form the deny-batch-inference policy.